Release 0.2.1 of ClaudeForFoundationModels (the anthropics/ClaudeForFoundationModels repository) was published on 2026-09-22, and what it added was the model `claude-opus-5-5`. It was the first release after 0.2.0 of 2026-09-09, the version that adopted Xcode 27 beta 5 as part of a breaking change. Version 0.2.1 listed no breaking change of its own.